# Troubleshooting sign-in for the Claude Office add-in

The symptoms below apply to manifests built with `build-manifest.mjs` from the claude-for-msft-365-install plugin.

**Every Outlook user sees "Need admin approval" on first open.** The tenant-wide admin consent for Microsoft Graph is missing. Outlook reads mailbox and calendar data through Graph, so the one-time consent is needed regardless of the model's cloud. Run `/claude-for-msft-365-install:consent` before deploying.

**Sign-in fails with AADSTS700016.** This opaque error follows from a non-global `graph_cloud` (the key naming the tenant's national cloud) without `graph_client_id`. The build script enforces the same rules the add-in applies at load, so it also requires that pairing and treats an unrecognized `graph_cloud` value as a hard error. If the key is set for Outlook, confirm that the `office` manifest has it too, because it governs the Entra SSO authority for Word, Excel and PowerPoint.

**AWS does not accept a `.us`-issued idToken.** With Bedrock or workload identity federation, the issuer is `https://login.microsoftonline.us/{tenant}/v2.0`. The AWS OIDC identity provider must use that issuer in place of the `.com` one.

**A validator rejects the access token requested through `entra_scope`.** Check for `accessTokenAcceptedVersion: 2` in the Entra app manifest. Without it the tokens are v1.0; with it they carry `iss = login.microsoftonline.com/<tid>/v2.0`, `azp` and `preferred_username`. Also verify the setup: an API exposed at `api://<guid>`, a scope such as `access_as_user`, delegated permission for the same app, and tenant admin consent.

**A scope is missing from the `scp` claim.** A comma- or whitespace-separated `entra_scope` list normally appears space-joined in `scp`. Scopes for two different APIs fail or silently honor only one, since a token has one `aud`. For all consented scopes, prefer `/.default`.